A DevOps engineer notices that in riv2025-long-horizon-coding-agent-demo, Anthropic's archived re:Invent 2025 repository, the agent writes infrastructure code but a separate pipeline deploys it. How does the agent learn that the resources exist and what the API address is?

The link is deploy-state, an AWS SSM parameter at `/claude-code/infra/deploy-state`. The GitHub Actions workflow `deploy-infrastructure.yml` writes it as a JSON blob after CDK deploys succeed. It contains four fields:

- `ApiUrl`
- `FrontendBucketName`
- `DistributionId`
- `status`

The agent polls this parameter to know when infrastructure is ready. After pushing its CDK stack and stub handlers, it waits until `status=succeeded`, then reads `ApiUrl` and goes on to implement the full Lambda handlers.